# Annotated trace: a primary stream with subordinate threads

The sequence below is an illustrative excerpt from the primary stream of a multiagent session in Claude Managed Agents (beta). The primary thread belongs to the agent that the session runs, and this agent has dynamic workflows turned on.

```
1  session.thread_status_running
2  session.thread_created
3  agent.thread_message_sent
4  session.thread_status_running
5  agent.thread_message_received
6  workflow_run.created
7  session.thread_created
8  session.thread_status_terminated
```

**Line 1** proves nothing about multiagent use. Every session emits it for its primary thread.

**Lines 2 and 7** share a type, and `workflow_run_id` separates them. Here line 2 has `null`, which marks a thread outside any workflow run, and line 7 holds the run's ID. SDKs show the empty case as `None` (Python), `nil` (Ruby), `Optional.empty()` (Java) or `""` (Go).

**Line 3** is outgoing. On the primary thread, it means the session's agent gave another agent a task or follow-up.

**Line 4** comes from the child thread. Multiagent sessions cross-post child-thread transitions to the primary stream.

**Line 5** is incoming: another agent sent a report or question. On any stream, "sent" and "received" are judged from the thread whose stream carries the event.

**Line 6** appears because dynamic workflows are on, which puts `workflow_run.*` events on the session's stream. Had the client sent `user.interrupt` after this line, the agent would have stopped, but no workflow run would have ended.

**Line 8** closes a thread to further input. In this trace the server archived the workflow run's thread itself. An unrecoverable error, or the end of an advisor thread's consultation, would produce the same event.